On Monday morning, nobody who manages a nonprofit's Claude Team plan can log in. Leila, the operations lead, checks with the Primary Owner and the other Owners and Admins, and each of them is stuck at the sign-in screen. She drafts a help request from her personal mailbox.

The right move is to contact Anthropic Support, but the sender matters. When none of a Claude organization's Owners or Admins can sign in, the request should come from the email address of an Owner or the Primary Owner. Leila sets her draft aside and asks the Primary Owner to write from his own address instead.

Support verifies ownership of the organization and helps it regain access, after which the nonprofit can correct the single sign-on (SSO) configuration that caused the lockout.